**Heartbeat URL and auth for self-hosted environment work on Google Cloud, Anthropic managed?**

On Google Cloud (Anthropic managed), the beta Record Heartbeat endpoint is served from `claude.googleapis.com`, under a path that includes your project, the `global` location and your workspace ID, followed by `/invoke` and the usual endpoint path. Authentication is a bearer token printed by `gcloud`, and the POST has no body:

```bash
curl https://claude.googleapis.com/v1/projects/$ANTHROPIC_GOOGLE_CLOUD_PROJECT/locations/global/workspaces/$ANTHROPIC_GOOGLE_CLOUD_WORKSPACE_ID/invoke/v1/environments/$ENVIRONMENT_ID/work/$WORK_ID/heartbeat \
    -X POST \
    -H 'Content-Length: 0' \
    -H 'anthropic-version: 2026-10-21' \
    -H 'anthropic-beta: managed-agents-2026-04-01' \
    -H "Authorization: Bearer $(gcloud auth application-default print-access-token)"
```

This request keeps the lease on the work item. You don't have to send it yourself, because the pre-built environment worker in the SDKs and CLI handles heartbeats.